Handing a codebase to an agent in Claude Managed Agents (beta) happens when the session is created. The developer states where the code lives on GitHub, where it should appear (here `/workspace/repo`), which branch to use and which token grants access, with the token read from `process.env.GITHUB_TOKEN`. These values form one `github_repository` entry in the session's `resources` array. In TypeScript, with `agent` and `environment` already created:

```typescript
const session = await client.beta.sessions.create({
  agent: { type: "agent", id: agent.id, version: agent.version },
  environment_id: environment.id,
  resources: [{
    type: "github_repository",
    url: "https://github.com/owner/repo",
    mount_path: "/workspace/repo",
    authorization_token: process.env.GITHUB_TOKEN,
    checkout: { type: "branch", name: "main" },
  }],
});
```